# Questions and answers: when and where Claude Code warnings show up

**My colleague on macOS saw `Transcript writes are failing` right after a permission error. On Windows, mine took longer. Why?**
Claude Code times this warning by error type. On macOS and Linux, a permission error counts among the conditions that don't clear on their own, so the warning appears on the first failure. A full disk, an exceeded disk quota, a read-only filesystem, and a path longer than the filesystem allows also trigger it at once. Permission errors on Windows fall with most other errors, where failures must repeat over at least a minute first.

**I only saw the words `this model isn't recognized` under the prompt. Is there more?**
That is the short form of a configuration warning. The `/notifications` command shows the full text, provided your session has that command.

**`/notifications` doesn't list something I saw yesterday. Where else can I look?**
For a warning from an earlier session that `/notifications` omits, run `/status` and read **System diagnostics**.

**I mistyped a tool name in a deny rule. Where would Claude Code tell me?**
In an interactive session, check just below the startup banner. Some permission-rule warnings appear as rows there:

```text
⚠ Deny rule Bsh matches no tool · check for typos
```

**The banner area shows nothing. What next?**
The second place for startup warnings is the debug log, which exists only in debug mode. Start Claude Code from your shell with `claude --debug-file <path>`, then open the file at the path you gave.